The `design-mcp-workflow` skill in the partner-built Zoom plugin (anthropics/knowledge-work-plugins on GitHub) sets `user-invocable: false` in the frontmatter at the top of its `SKILL.md` file:

```yaml
---
name: design-mcp-workflow
description: Design a Zoom MCP workflow for Claude. Use when deciding whether Zoom MCP fits a task, when planning tool-based AI workflows, or when separating MCP responsibilities from REST API responsibilities.
user-invocable: false
---
```

According to its instructions, the skill applies when a user wants Claude or another MCP-capable client to interact with Zoom via tool calls instead of only deterministic API code.